**`response_option=3` in the Zoho Books connector**

`response_option=3` makes the Zoho Books connector return count and totals only. The Zoho Books reference of the month-end-prep skill, in Anthropic's small-business plugin, says this gives sums more cheaply than listing every document. One use is on `list_invoices` with `date_start` and `date_end`, where the option yields the summed `total` of invoiced revenue for the date range.